Four plus five is the count to check when reviewing an IAM Deny meant to keep both files and batches out of a Claude Platform on AWS workspace. The file side lists `CreateFile`, `GetFile`, `ListFiles` and `DeleteFile`. The batch side lists `CreateBatchInference`, `GetBatchInference`, `ListBatchInferences`, `CancelBatchInference` and `DeleteBatchInference`. Each name takes the `aws-external-anthropic:` prefix. With all nine present, the policy is a complete lockdown of files and batches.